Three calls appear in the history after a client reconnects to a Claude Managed Agents session. The first has a result in that history. The second has no result yet, but the client's own record says it began the work before the connection dropped. The third has neither. The client starts and answers the third, and starts neither of the others again. That sorting applies whenever history from `events.list()` is replayed on reconnect, and it depends on the client keeping a record of calls it started. Async tools come with separate guidance on reconnecting.